**First-timer here. In what order do I stream and send so I see everything a Claude Managed Agents session does with my prompt?**

Stream first, send second. A session's event stream delivers only events that happen after it opens, so anything emitted between an early send and a late stream won't reach you through it. In Python, put the send inside the stream's `with` block:

```python
with client.beta.sessions.events.stream(
    session_id=session.id,
) as stream:
    client.beta.sessions.events.send(
        session_id=session.id,
        events=[
            {
                "type": "user.message",
                "content": [{"type": "text", "text": "Review the auth module"}],
            }
        ],
    )
    for event in stream:
        ...  # process events
```

Notice the message format too: `content` is a list of content blocks, and the prompt itself sits in a block with `"type": "text"`.